**Mapping table: from SDK environment variables to the `/v1/oauth/token` body**

With Workload Identity Federation (WIF), the Anthropic SDK can assemble the token exchange on your behalf, needing no constructor arguments. Each value in the JSON body sent to `POST /v1/oauth/token` has a counterpart in the environment, apart from the constant grant type.

| Body field | Environment variable | Value format | Needed? |
| --- | --- | --- | --- |
| `grant_type` | none | `urn:ietf:params:oauth:grant-type:jwt-bearer` | Always |
| `assertion` | `ANTHROPIC_IDENTITY_TOKEN_FILE` or `ANTHROPIC_IDENTITY_TOKEN` | The identity provider's OIDC JWT | Always |
| `federation_rule_id` | `ANTHROPIC_FEDERATION_RULE_ID` | `fdrl_...` | Always |
| `organization_id` | `ANTHROPIC_ORGANIZATION_ID` | UUID | Always |
| `service_account_id` | `ANTHROPIC_SERVICE_ACCOUNT_ID` | `svac_...` | Optional |
| `workspace_id` | `ANTHROPIC_WORKSPACE_ID` | `wrkspc_...` | Conditional |

The grant is the `jwt-bearer` grant defined by RFC 7523. Rules, service accounts and workspaces carry tagged IDs with a prefix. The organization is the exception: copy its UUID from the Organization page of the Claude Console.

Rows two to four form the activation test. The SDK takes the direct environment-variable path only when the rule ID, the organization ID and one of the two identity token variables are all present. The workspace variable plays no part in that test.

Activation and a complete request are therefore separate matters. When the federation rule is enabled for all workspaces, or for more than one, a workspace must be named even though the path activates without it. When the rule has a single enabled workspace and the value is left out, the server selects that workspace. For the organization's Default Workspace, supply its `wrkspc_...` ID. The literal `default` is accepted but deprecated.